**Q: So my MCP server does one thing, which is call a cloud API. A coworker says packaging it as an MCPB bundle would be pointless. Is she right?**

She is, by the guidance of the build-mcpb skill in the mcp-server-dev plugin. MCPB packages a local MCP server with its runtime, and it is meant for servers that must run on the user's machine. The skill calls a bundle whose only job is hitting a cloud API "a remote server wearing an MCPB costume" and advises against building one. It gives two reasons: the user gains nothing from running that server locally, and the developer takes on a local-security burden for no reason. For a server that only hits cloud APIs, the skill points to a remote HTTP server instead.